**Who is responsible for what when Claude runs through Google Cloud**

The names of the two Google Cloud offerings of Claude each carry a parenthetical that identifies the operator. With Claude Models on Google Cloud (Anthropic managed), Anthropic operates the Claude API. With Claude Models on Google Cloud (Google managed), Google operates Claude models as part of Agent Platform, a Google Cloud product. In both cases the developer reaches Claude through a Google Cloud project.

Rate limits follow the operator. Anthropic manages them for the Anthropic managed offering, and Google Cloud manages them for the Google managed one.

Billing only partly follows the operator, because charges for either offering land on the Google Cloud bill. The route differs: Anthropic managed usage is billed through Google Cloud Marketplace, whereas Google Cloud bills Google managed usage as Agent Platform usage.

Administration differs as well. The Anthropic managed offering comes with a new Anthropic organization for the project, and its management console is the Claude Console at `platform.claude.com`, which is opened from the Google Cloud console. No Anthropic organization exists for the Google managed offering, and its management console is the Google Cloud console itself.

Access control stays in Google Cloud IAM for both, but with distinct roles. Three roles grant access to the Anthropic managed offering: `roles/claude.admin`, `roles/claude.user` and `roles/claude.viewer`. Agent Platform IAM roles grant access to the Google managed offering. Although both offerings accept Google Cloud credentials, an administrator grants access to each one separately, so a project that uses both needs two sets of grants.